**Twelve checks before shipping a slash command**

Before a Claude Code slash command goes out, its frontmatter description should be clear and its `argument-hint` field should document every argument. Comments should contain usage examples, common use cases should be shown, and error messages should be helpful. Requirements need documenting and related commands need listing. The changelog must be maintained, the version number updated and the README created or updated. Examples have to actually work, and troubleshooting has to be complete. These twelve items form the pre-release Documentation Checklist in the command-development skill of the plugin-dev plugin.